A property manager using a tenant-messaging assistant complains that the assistant stopped working and nobody warned her. The developer checks and finds that a teammate disconnected her account in the Console, assuming that Anthropic would notify her.

The assistant uses Linked billing, the beta Claude Platform OAuth feature that charges an app's Claude API requests to the customer's Claude organization. These endings of a connection send the customer no email:

- An Admin of the app's own organization unlinks the customer in the Console.
- The app's back end reuses a refresh token more than 30 seconds after its first use.
- The test user who approved the connection is removed from the app's **Test users** list.
- The app is deleted, which ends every connection at once.

The first case explains the complaint. The developer should tell the customer directly whenever the team unlinks them.